**Shell startup files and Claude Desktop SSH sessions**

`/etc/profile`, `~/.profile`, `~/.bash_profile`, `~/.zprofile` and `~/.zshrc` are files on the remote machine whose proxy and CA certificate variables a Claude Desktop SSH session can start without. A variable set in any of these five may therefore be absent from the session. On a Linux remote machine that needs a proxy or CA certificate, put the variables in `~/.claude/settings.json` on that machine and keep the keys that are already there.